Lena, a financial analyst, installed a Claude Code plugin that ships a packaged tool server, yet Claude has none of the tools it was supposed to add. She suspects a broken install.

The place to look is the **Errors** tab in `/plugin`. A plugin can include an MCP server as an MCPB bundle (a `.mcpb` or older `.dxt` file), and the bundle's own manifest can list settings it needs from the user in a `user_config` block. If a required setting has no saved value, Claude Code doesn't start the server, and the tab reports:

```
Bundled MCP server "<name>" was not started: it needs configuration
```

That message means the server is waiting for Lena's input. For a plugin from a marketplace, she selects it on the **Installed** tab of `/plugin`, chooses **Configure** and supplies the missing value.